**`["Read", "Grep", "Glob"]`: the read-only tool list (Claude Agent SDK)**

`["Read", "Grep", "Glob"]` is the value for the `tools` field that makes a Claude Agent SDK subagent read-only. A subagent is a separate agent instance spawned for a subtask, and with this list it can examine code but cannot modify files or run commands, since Edit, Write, and Bash are left out. Code reviewers and architecture analyzers are typical uses. One exception applies: enabling `memory` adds Write and Edit.

```python
from claude_agent_sdk import AgentDefinition

analyzer = AgentDefinition(
    description="Static code analysis and architecture review",
    prompt="Analyze code structure without making changes.",
    tools=["Read", "Grep", "Glob"],
)
```